**Distinguishing web search results from a web search error**

A web search in the Claude Messages API ends in either a list of results or an error, and both are delivered through the same `content` field. When that field is an object with `type: "web_search_tool_result_error"`, it reports an error. When it is an array, each element is a `web_search_result` giving a `title`, a `url`, an `encrypted_content` string and a `page_age` that can be null. The enclosing block also includes `tool_use_id` and `caller`, and its type is `web_search_tool_result`.